An inventory dashboard at a manufacturing firm asks, for every Claude plugin, who it was shared with. Some requests come back empty and others fail with `404`, and the developer has been labeling both "private."

The two results mean different things in the Claude Enterprise Plugins API. `GET /v1/organizations/plugins/{plugin_id}/shares` returns an empty list for a member-owned plugin whose owner has not shared it. It returns `404` for an organization-owned plugin, which has installation settings rather than shares, readable at `GET /v1/organizations/plugins/{plugin_id}/installation_settings`.

One more check belongs before the "not shared" label. An empty page is the whole list only if its `next_page` is `null`. If `next_page` holds a value, the dashboard has to keep paging before it draws a conclusion.